A game studio stored a GitHub token for Claude and saw it accepted, yet Claude's GitHub requests go out without it. A second token, for the studio's build server, works.

A credential added with the Claude Tag API (beta, Claude Enterprise organizations only) applies when Claude's request matches both `allowed_hosts` and `path_prefixes`. The request has to be HTTPS on port 443, while the HTTP method doesn't matter. The build server meets those conditions.

GitHub falls under an exception. Credentials are never applied to requests that domain entries don't cover, and the API still accepts such hosts without complaint. In an environment that Anthropic hosts, that group includes requests to GitHub and requests made by Claude's fetch tool. A successful create call therefore doesn't prove that the credential will be used. When a request lacks its secret, check the host, the path, the port, and this exception.